A wholesale coffee roaster gets emails from two new buyers in one morning. Dev, the owner, wants each person filed under the right company in Salesforce without guesswork.

Salesforce keeps a contact's company in the `AccountId` field, which points to an Account record. Anthropic's small-business plugin includes the `crm-autopilot` skill, and its rule for this field depends on the email domain. If the domain matches exactly one Account, Claude is to propose that Account. If it matches no Account, or matches several, Claude is to leave `AccountId` blank and tell the owner so.

Suppose the first buyer's domain belongs to a single café already in Dev's org: that Account is proposed. The second buyer's domain appears on three Accounts, so the company is ambiguous, the field stays empty, and Dev is told that it was left blank.